**Q: A teammate suggests flipping the numeric codes that we send for memory store permissions on upgrade day. Is that the recommended fix in self-hosted Claude Managed Agents?**

The recommended fix is to stop sending numbers. In releases after 0.16.0, the numbers for a memory store's `access` swapped meanings. A client that keeps sending the same number gets the other permission, and no error flags it, so a store meant to be read-only can become writable.

Send the names instead:

- `read_only`
- `read_write`

Check every client that sets `access`, since nothing in the response will point you to one that still sends a number. The change applies to any upgrade from 0.16.0 or earlier.